# Discounting and Sensitivity in a Five-Year DCF

A discounted cash flow (DCF) valuation depends on a discount rate, and the Task 3 (Valuation Analysis) workflow of the initiating-coverage skill in Anthropic's financial-services repository uses the weighted average cost of capital (WACC) for that role. WACC enters twice. The unlevered free cash flow of year t is divided by (1 + WACC)^t, and the results for years 1 through 5 are summed. The terminal value, which stands for value beyond the forecast, is divided by (1 + WACC)^5, matching the last forecast year. Adding these two present values gives enterprise value.

The workflow labels the next analysis, DCF sensitivity, CRITICAL. Claude is told to produce a pair of two-way tables of price per share and to note the base case for each. One varies WACC against the terminal growth rate. The other varies revenue CAGR (compound annual growth rate) against the terminal-year EBITDA margin.

The first table is to be formatted as a heatmap, green for high values, through yellow, to red for low values. Its illustrative version runs WACC from 9.0% to 12.0% and terminal growth from 1.5% to 3.5%. The price climbs as WACC drops and as growth increases: the highest cell is $68, at 9.0% WACC and 3.5% growth, and the lowest is $36, at 12.0% WACC and 1.5% growth. The stated base case, WACC of 10.8% with growth of 2.5%, gives $46.

The second illustrative table spans revenue CAGR of 15% to 35% and margins of 28% to 36%, with a base case of 25% and 32% giving $56.